Leaving Auto mode or bypass permissions mode doesn't make Claude ask before every file upload in a local Code session of Claude Desktop on third-party (3P). Whichever permission mode the session uses, most uploads from its folders need no approval from the user when the destination in the built-in browser is a `localhost` page. Claude can upload files this way from Claude Desktop 19.39161.0 on.